An online furniture shop wants a helper called Birch that answers questions about deliveries and returns. The developer, Amara, prototyped it on the Claude Agent SDK by copying settings from a coding project, including the `claude_code` preset, which is the system prompt of the Claude Code CLI.

Birch shouldn't present itself as Claude Code, and that is a case of different identity. A support bot, a data-analysis assistant, or any other domain-specific agent needs its own name, scope and persona. The way to give it those is a custom system prompt: Amara replaces the preset with a string she writes, set as `systemPrompt` in TypeScript or `system_prompt` in Python, stating who Birch is and what it handles.

Since the SDK sends only her text, Amara also takes on writing whatever tool guidance and safety instructions Birch still requires.